**Postmortem: memory changes missing after a worker restart**

*Summary.* During a deploy, our self-hosted worker for Claude Managed Agents (beta, Python SDK) was terminated while it held a session. Memory files that the agent had changed were not uploaded.

*Setup.* We run the in-process pattern: the worker that claims a session also executes its tool calls, in one shared working directory, `/workspace`. The process that we restarted was therefore the one doing the session's work. We had picked the SDK worker over the `ant` CLI because both support memory stores, but the CLI uses default sync settings and the SDK makes sync configurable.

*What was correct.* Authentication needed no change. The script reads `ANTHROPIC_ENVIRONMENT_KEY` and `ANTHROPIC_ENVIRONMENT_ID`, imports `EnvironmentWorker` from `anthropic.lib.environments`, and authenticates with the environment key.

*Cause.* We had installed no signal handlers, so SIGTERM killed the process. A worker gets to stop its in-flight work item and upload changed memory files when its task is canceled.

*Fix.* The body of our async `main()` now routes both signals to `task.cancel`:

```python
async with AsyncAnthropic(auth_token=environment_key) as client:
    worker = EnvironmentWorker(
        client,
        environment_id=environment_id,
        environment_key=environment_key,
        workdir="/workspace",
    )
    task = asyncio.create_task(worker.run())
    loop = asyncio.get_running_loop()
    for signum in (signal.SIGINT, signal.SIGTERM):
        loop.add_signal_handler(signum, task.cancel)
    with contextlib.suppress(asyncio.CancelledError):
        await task
```

The script gained imports for `contextlib` and `signal`. Holding the task returned by `asyncio.create_task(worker.run())` gives the handlers something to cancel, and awaiting it inside `contextlib.suppress(asyncio.CancelledError)` lets `main()` return normally once the worker has finished.

*Follow-up.* The deploy script now sends SIGTERM and waits for the process to exit on its own.